**Lowering the auto-compact window for a subagent**

When `CLAUDE_CODE_AUTO_COMPACT_WINDOW` sets the compaction window in Claude Code, a subagent can be given a smaller window but not a larger one. The smaller window became possible in Claude Code 2.1.312, released October 27, 2026; before that release, the subagent's own value did nothing once the variable was set. That subagent value is named `autoCompactWindow`.